# Decision guide: local `/code-review` or ultrareview in Claude Code

Claude Code offers a local review, `/code-review`, and a cloud review called ultrareview, started with `/code-review ultra`. Ultrareview sends a fleet of reviewer agents into a cloud sandbox on Anthropic's infrastructure to find and verify bugs in a branch or pull request ahead of a merge. Because it is a research preview, its behavior, pricing and availability may change with feedback.

## First question: is ultrareview possible for you?

| Situation | Outcome |
|---|---|
| Claude Code runs on Amazon Bedrock, Google Cloud's Agent Platform or Microsoft Foundry | Not available; `/code-review ultra` runs a local review in the session |
| Organization has enabled Zero Data Retention | Ultrareview can't run |
| Organization has the HIPAA configuration applied to Claude Code and Cowork | Ultrareview can't run |
| Organization uses customer-managed encryption keys (CMEK) | Ultrareview can't run |
| **Allow self-hosted environments** setting is turned on for the organization | Claude Code refuses to start ultrareview |

Whenever ultrareview can't be run, `/code-review` is the fallback, and it reviews the changes locally.

## Second question: do its advantages match what you need?

Choose ultrareview if you want findings that have been checked. Every item it reports is reproduced and verified independently, which steers the output toward real bugs and away from style suggestions.

It also fits when you want a wider search. More reviewer agents examine the change in parallel than in a local review, and they surface problems that the local review can miss.

A third reason is keeping your terminal available. The whole review executes in the cloud sandbox and uses no local resources, so you can continue with other work while it runs.